Owner access (beta) is a permission for Claude Enterprise custom roles that gives the role all the admin permissions of an Owner. It matches the Owner role, not the Primary Owner role. Owners get their permissions directly from the Owner role and skip custom roles. Owner access lets a user have full admin access while their capabilities, connectors, and models are still governed by the custom roles assigned to their groups. The user's role must be "Custom," and they must be in a group assigned to the role.